**Q: I'm new to Office add-ins. How do I get Claude into PowerPoint just for me? I can't figure out what to search for.**

The listing isn't named after PowerPoint, which may be the snag. To install Claude for PowerPoint for yourself:

1. Go to the "Claude for Microsoft 365" listing on Microsoft AppSource (https://marketplace.microsoft.com/en-us/product/office/WA200010725?tab=Overview).
2. Select "Get it now".
3. Open PowerPoint, activate the add-in, and sign in with your Claude account.

Claude for PowerPoint is generally available on Pro, Max, Team, and Enterprise plans. It runs in PowerPoint on the web, on Windows with a Microsoft 365 subscription (build 16.0.13127.20296 or later), and on Mac (version 16.46 or later with macOS 13.3 or later).